The owner of a family-run print shop is hiring a sales rep who will get a yearly performance payout but no ownership stake. In the offer letter template from the job-post-builder skill of Anthropic's Small Business plugin, equity and bonus are separate paragraphs, each tagged IF APPLICABLE. The field reference says to delete the entire section if there is no equity, and likewise if there is no bonus.

She removes the equity paragraph. Had it applied, it would offer eligibility for a grant of shares or options at fair market value on the date of grant, subject to Board of Directors approval and the company's equity incentive plan, vesting over a stated schedule such as "four years with a one-year cliff". She keeps the bonus paragraph, which names a target amount or percentage of base salary, subject to company and individual performance.